**One date written two ways in a Claude compaction request (C#)**

Compaction on the Claude API (beta) is specified in two spots of a C# request, and the same digits appear in both. With hyphens, they end the flag that `Betas` receives: `compact-2026-01-12`. Without hyphens, they sit inside the name of the object placed in `ContextManagement.Edits`, which is `BetaCompact20260112Edit`. The Anthropic C# SDK takes the pair on a single `MessageCreateParams` from `Anthropic.Models.Beta.Messages`.

```csharp
var betaParams = new MessageCreateParams
{
    Model = "claude-opus-5-6",
    MaxTokens = 16000,
    Betas = ["compact-2026-01-12"],
    ContextManagement = new BetaContextManagementConfig { Edits = [new BetaCompact20260112Edit()] },
    Messages = messages,
};
```